An engineer at a logistics firm, Hana, maintains an agent on the Claude API that handles shipment questions over many turns. After a deployment, requests started missing the prompt cache. Several teammates had touched the code that week, and she cannot tell whether someone swapped the model, edited the instructions, changed the tool list or altered the conversation history.

Cache diagnostics, a Claude API public beta announced by Anthropic on May 13, 2026, narrows this down. The API reports a `cache_miss_reason`, a value showing whether the model, system prompt, tools, or messages changed from the previous turn. Those four categories match Hana's four suspects. To get it, she passes `diagnostics.previous_message_id` on the Messages request and sends the `cache-diagnosis-2026-04-07` header.